**Q: I'm in-house counsel and AI questions keep landing on my desk. Does Anthropic's claude-for-legal repository have anything for that kind of work?**

It does. The AI Governance Plugin, `ai-governance-legal`, in Anthropic's claude-for-legal GitHub repository is built for in-house AI governance counsel. It covers four workflows: use case triage, AI impact assessments, vendor AI review, and gap analysis that compares a regulation to policy.

The plugin is organized around a team practice profile, which is a record of your team's positions and house style. It learns that profile from three kinds of material: your AI policy, a reference impact assessment, and your key vendor AI agreements. Every output is a draft for attorney review, not a legal conclusion.